No encryption is applied to the files written during a clinical trial forecast. They land as plain files in the run folder, the per-trial directory that the user sets up and grants to Claude Science with Read & write access. This is stated under "Where your data goes" in the README of Anthropic's clinical-trial-forecast skill, whose scripts are what write those files; the skill lives in the anthropics/life-sciences repository.